`subject_prefix` has two forms in a Claude Platform Workload Identity Federation rule, and both compare against the JWT's `sub` claim with case sensitivity. Without a trailing `*`, the value has to equal `sub` exactly. With a trailing `*`, `sub` must start with the characters before the asterisk. The value `repo:acme-corp/*` therefore matches any `sub` that begins with `repo:acme-corp/`, but not one that begins with `repo:Acme-Corp/`.